The timetable screen of a ferry operator's passenger app has gone through eleven drafts. For each one, the developer edits a prompt in a script, calls the Claude API, saves the returned markup and opens it in a browser. What she wants is to look at a layout, react to it and watch it change.

Claude Design fits this stage of the work. It sits outside the Claude API and provides a canvas and design tools, where Claude generates designs and iterates on them interactively. She can do the visual exploration there without her script. The getting-started article is at https://support.claude.com/en/articles/14604416-get-started-with-claude-design.

If her product later generates front ends through the Claude API, the lever there is different: Anthropic's sample `<frontend_aesthetics>` snippet, a block of design guidance that goes in the system prompt.